**ToolUniverse integration for Claude**

ToolUniverse gives Claude access to a library of 600+ vetted scientific tools. Within Claude for Life Sciences, it supports exploring large hypothesis spaces, comparing competing hypotheses and iterating through fast-to-slow cycles of analysis. ToolUniverse is available as a Desktop Extension, which means that it is accessed through the Claude Desktop App.